**Q: Quality matters more than cost for us. What do Claude's top three effort levels give me?**

As a general guide to the effort parameter, which governs how many tokens Claude spends:

- `high` spends as many tokens as the task needs for excellent results. Use it for complex reasoning, difficult coding problems and agentic tasks.
- `xhigh` extends capability for long-horizon work, meaning agentic and coding tasks that run over 30 minutes with token budgets in the millions.
- `max` puts no constraint on token spending other than the output token limit. It's intended for the deepest possible reasoning and the most thorough analysis.

Most models, but not all, offer `xhigh` and `max`. Where your model's own recommended effort levels differ from these descriptions, follow those instead.